# Segmenting a prompt by how often its parts change

In prompt caching on the Claude Messages API, a breakpoint is a `cache_control` parameter on a content block, and the cache is written only at that block. The starting design is therefore simple: find the last block that is identical in every request and mark it. All later requests read that one entry, and for most prompts this is sufficient.

Three circumstances justify going further.

1. **The conversation outruns the lookback window.** When growth moves the breakpoint 20 or more blocks beyond the last cache write, the earlier entry is out of range.
2. **Sections change on different schedules.** System instructions that rarely change and RAG context that changes daily can be cached separately with two breakpoints.
3. **Cost optimization calls for explicit control** over exactly what is cached.

The ceiling is 4 breakpoints per prompt. Using all of them carries no charge of its own, since pricing depends on how much content is cached and read and not on the count of markers.

A full layout assigns one breakpoint to each segment:

| Breakpoint | Segment |
|---|---|
| 1 | Tool definitions |
| 2 | Reusable instructions |
| 3 | RAG documents |
| 4 | Conversation history |

A change at any breakpoint invalidates that segment and everything after it, while earlier segments stay valid. Updating the documents, for instance, still reuses the tools and instructions.

This arrangement works well for RAG applications carrying large document contexts, agent systems with multiple tools, long-running conversations that need to maintain context, and applications whose prompt parts are optimized independently.